**Pointing an outcome at a checklist that is already stored as a file**

If the standards for judging an agent's work already exist as a file with an ID, they need not be pasted into the request. Claude Managed Agents, which is in beta, lets an outcome event refer to that file by ID. Standards that exist only as a string can travel inline instead. Both options go in the required `rubric` field of `user.define_outcome`: `{type: "file", file_id}` for the reference and `{type: "text", content}` for the inline text.

```json
{
  "type": "user.define_outcome",
  "description": "Write release notes for the new build",
  "rubric": { "type": "file", "file_id": "file_01..." }
}
```